### Flag inputs of the `Grep` tool (Python Agent SDK)

`Grep`, the regular-expression search tool in the Python Agent SDK, accepts several optional flags as dict keys. `-i` makes the search case-insensitive, `-n` shows line numbers, and `-o` prints only the matched parts of each line; these three are bools. The integer flags control surrounding lines: `-B` for lines before each match, `-A` for lines after, and `context` for both sides, with `-C` as its alias.

```python
# Excerpt of the Grep input
{
    "-i": bool | None,
    "-n": bool | None,
    "-B": int | None,
    "-A": int | None,
    "-C": int | None,
    "context": int | None,
    "-o": bool | None,
}
```